Notes from a planning meeting at a travel-itinerary startup say to send an event to the Claude session and to make it visible in the trip-planning trace. The Ruby developer who picks up the ticket guesses that the method name is plain `send`.

In the Anthropic Ruby SDK, the method for sending session events is `client.beta.sessions.events.send_`. It lives under the `beta` namespace, and its name ends in an underscore, which has to be typed.

The tracing half of the ticket depends on where the call is placed. Put it inside a `tracer.in_span` block, using the application's own OpenTelemetry tracer:

```ruby
tracer.in_span("plan_trip") do
  # send the session event here with client.beta.sessions.events.send_
end
```

A span is one recorded operation in a trace. With this placement, the `plan_trip` span contains the SDK span, and the SDK span contains the API span.